On her first week at a personal injury firm, a trainee paralegal is handed a mass of unsorted hospital records and told to work out what happened to the client and when. The document she is being asked for is a medical chronology. As Anthropic's case study on Eve Legal describes it, a chronology includes the ledger of a client's injuries, the treatment timeline, what it cost, and what came after. The job is large because a single personal injury case file arrives as anywhere from 2,000 to 100,000 pages of unstructured records. A paralegal previously analyzed those pages line by line. Eve Legal, an AI-native platform for plaintiff-side firms, uses Claude to extract the contents of each new document and build it into the chronology.